**"blocked by the network egress proxy" won't go away**

*Claude Tag keeps saying "blocked by the network egress proxy". I added the domain to our bundle and nothing changed. Bug?*

It isn't a bug. In an Anthropic-hosted environment, that exact message comes from Claude's built-in fetch tool, the tool Claude uses to open pages. Domain entries in a bundle apply to requests that pass through Agent Proxy, so adding one doesn't clear this message. Fetch tool pages follow the network access setting of the channel's environment, meaning the compute configuration its sessions run in. Give the channel an environment whose network access allows the host. Environment changes reach new threads, so test in a fresh one.